**`MaxSessions 1` in sshd_config. Can Claude Desktop still connect?**

Yes, but only through the device's OpenSSH client. `MaxSessions 1` allows a single session per SSH connection, and Claude Desktop's built-in SSH client needs several on one connection.

On macOS and Linux devices, the OpenSSH client is already the default, and the app must be Claude Desktop 3.1623.0 or later. Windows devices have to be set to use the OpenSSH client for every host. Expect more sign-ins on such a host, at least two each time a device connects. If you'd rather keep the built-in client, raise the limit on the server, for example to OpenSSH's default of 10.